A customer-support product manager asks her mobile developers whether the phone app itself can find out when the chat assistant hands a conversation off to support, given that the chat runs as a web page inside the app.

Zoom's own samples show a way. The samples validation in the Zoom plugin's virtual-agent skill (partner-built, in anthropics/knowledge-work-plugins) confirms that Zoom's Virtual Agent Android and iOS samples forward the `support_handoff` event from JavaScript to native code. The event starts on the web side and is passed across to the app.

Her developers can study this forwarding in zoom/virtual-assistant-android-sample and zoom/virtual-assistant-iOS-sample, searching for the exact string `support_handoff`. The validation advises using those repositories as implementation patterns.